**My Claude agent stalls whenever a ticket leaves something out, like which file holds the bug. What can I put in the system prompt so it just gets going?**

Add a block that makes action the default. This sample is written for Claude's latest models, including Claude 4.6 and later:

```text
<default_to_action>
By default, implement changes rather than only suggesting them. If the user's intent is
unclear, infer the most useful likely action and proceed, using tools to discover any
missing details instead of guessing. Try to infer the user's intent about whether a tool
call (e.g., file edit or read) is intended or not, and act accordingly.
</default_to_action>
```

For your tickets, the middle sentence does the work: Claude is told to choose the most useful likely action and to look up gaps with its tools, not to guess. The last sentence asks it to judge whether a read or an edit is actually wanted.